**Q: Honest question: are the Claude API's limits just polite guidelines? I assumed the monthly cost one, at least, was only a billing reminder.**

No, both kinds are real. The Claude API enforces rate limits, meaning the maximum requests and tokens per minute, and it also enforces spend limits, meaning the maximum monthly cost of API usage. There are two reasons behind them: preventing misuse and managing capacity. Design your application on the assumption that the per-minute caps and the monthly cap will each be applied. If the values on your organization's usage tier don't fit a legitimate workload, the route is to request higher limits, and organizations can also move to a higher tier over time.